The effort parameter on Claude Opus 5 controls how much the model thinks, not how long its visible response is. Changing `output_config.effort` in a Messages API request does not reliably shorten what Claude Opus 5 writes back. A developer who wants briefer replies from this model should state the desired length in the prompt.